Amira has Claude linked to an online service through a remote connector, and it works well. Now she wants Claude to open a folder of drafts on her own computer and edit them in place, and she wonders whether another remote connector will do the job.

For this task she should pick a desktop extension. Desktop extensions are installable packages that run Model Context Protocol (MCP) servers, which connect Claude to tools and data, locally on the user's machine for use with Claude Desktop. They provide access to local resources that remote connectors cannot reach, and that includes direct filesystem access. The rule Amira can apply is simple: when Claude needs to read or manipulate something on her machine, a desktop extension in Claude Desktop is the choice over a remote connector.